# How to track usage and brief your members when unified Claude is on

This how-to is for people who manage a Claude organization on a Team or Enterprise plan with **Chat and Cowork unified** turned on. That setting gives members the unified Claude experience, where chat and Claude Cowork happen in one conversation.

**1. Pick the right view for the question.** When you need a record of Cowork activity, export it through monitoring. For usage across your members, open the usage analytics that Team and Enterprise plans provide.

**2. Show members where their own numbers are.** Each person can check their usage in **Settings > Usage** (claude.ai/settings/usage).

**3. Compare accounts with care.** For as long as accounts are still moving over, the measurement of usage may differ slightly between those with the unified experience and those without it. Accounts on the same plan don't always match, and on Enterprise plans access can also depend on a member's role, so find out which experience a member has before comparing figures. A message box with both **Chat** and **Cowork** options means that member doesn't have the unified experience yet.

**4. Tell members which five features change.**

- **Add from GitHub** has no support in the unified experience.
- Conversations can't be branched from an earlier point.
- Incognito chats remain usable, though Claude can't create files or run code in them.
- Search skips older Cowork tasks.
- Dispatch has been retired.

Members who used Cowork before keep their connectors, skills, artifacts, and files, all of which carry over.